**Q: I set up my robots.txt for Anthropic's bots once and would rather not keep rechecking their guidance. Is there a way to hear about updates?**

A notification form covers this. The Claude Help Center article about Anthropic's web crawling, which explains ClaudeBot, Claude-User and Claude-SearchBot and how site owners can limit or block them, links to a form. Complete it and you can be notified when that article changes substantially.

The notifications concern substantial changes to the article. For questions about the bots, or to report one that seems to be malfunctioning, email Anthropic from an address that includes the domain involved.